**Screen sharing in the Zoom plugin's complete React example**

`ScreenShareContainerComponent` appears in the Zoom plugin's complete `@zoom/videosdk-react` example only when `screenshareUsers.length > 0`, and it maps each `userId` to a `ScreenSharePlayerComponent`. The local preview is a `LocalScreenShareComponent` holding `ScreenshareRef`. A button starts sharing through `startScreenshare({ audio: true })`. The ref and the function both come from the `useScreenshare()` hook.

```tsx
const screenshareUsers = useScreenShareUsers();
const { ScreenshareRef, startScreenshare } = useScreenshare();

{screenshareUsers.length > 0 && (
  <ScreenShareContainerComponent className="screenshare-view">
    {screenshareUsers.map(userId => (
      <ScreenSharePlayerComponent key={userId} userId={userId} />
    ))}
  </ScreenShareContainerComponent>
)}

<LocalScreenShareComponent ref={ScreenshareRef} />
```